**Where's the unarchive call for memory stores? I can't find it anywhere and I assume I'm just missing it.**

You aren't missing it: Claude Managed Agents (beta) has no unarchive operation for memory stores, the workspace-scoped containers that keep agent memory across sessions. ArchiveMemoryStore (`POST /v1/memory_stores/{memory_store_id}/archive`) is permanent.

After archiving, two things are blocked. The store can't be written to, and it can't be attached to new sessions. Three things keep working through the API: reads, deletes and redaction. You can therefore still retrieve what the store holds and remove content from it, but you can't return it to active use. Archive a store only when no future session needs to attach it and nothing needs to write to it again.